**Once we're approved for zero data retention on the Claude Fable models, is that locked in? I'm writing our roadmap and want to treat it as fixed.**

I wouldn't treat it as fixed. Anthropic may modify or withdraw the transitional zero data retention (ZDR) arrangement for Claude Fable 5.2, Fable 5.1, and Fable 5. Misuse is one stated trigger, and Anthropic's ability to change the arrangement isn't limited to that case.

The option is also temporary by design. It is offered to eligible customers for a limited time as a transition to Enterprise Frontier Safeguards (EFS), which rolls out in phases beginning in Fall 2026 and combines automated safety monitoring with the option to keep retained monitoring data in cloud infrastructure you control. The standard policy for these three models is retention of prompts and completions for at least 30 days by default.